Application-driven is the term that the Model Context Protocol (MCP) proposal SEP-1686 (created 2025-10-20) uses for how responsibility for tasks is divided. A task is a durable state machine wrapping a request. Receivers, the parties handling requests, tightly control which requests support task-based execution, which may be none, and they manage the lifecycles of those tasks. Requestors, the parties sending requests, are responsible for augmenting requests with tasks and for polling on the results. SEP-1686 is preserved as a record of the experimental feature in the `2025-11-25` specification and is not updated for later changes.